**Two tokens come back, and each has its own deadline**

After a customer token refresh succeeds with status `200`, your secret store needs four new values. Claude Platform Linked billing (OAuth, beta) answers with a fresh `access_token`, a replacement `refresh_token`, and a lifetime for each. To turn those lifetimes into absolute Unix seconds, Anthropic's Python refresh code reads the clock ahead of the POST with `issued_at = int(time.time())`. The access token's deadline uses the response field `expires_in`, and the refresh token's deadline uses `refresh_token_expires_in`:

```python
expires_at = issued_at + body["expires_in"]
refresh_expires_at = issued_at + body["refresh_token_expires_in"]
```

`body` is the parsed JSON of the response.